`anthropic_beta_tunnel`, the Anthropic Terraform provider's resource for an MCP tunnel, takes no required arguments. Its three arguments, `betas`, `deletion_protection` and `display_name`, are all optional. A minimal configuration sets only a display name:

```terraform
resource "anthropic_beta_tunnel" "example_beta_tunnel" {
  display_name = "Internal MCP servers"
}
```

Both `example_beta_tunnel` and `"Internal MCP servers"` are example values that can be replaced.